Finance professionals were the audience for six skills that Anthropic added to Claude just after the Agent Skills launch. Client presentations come from the pitch materials skill, and M&A analysis with standardized frameworks comes from due diligence. Research reports with financial models are the work of initiation coverage. Quarterly results and investment update reports go to earnings analysis. Comps tables with multiples and benchmarking are produced by comparable company analysis. Discounted cash flow models, including WACC calculations and sensitivity analysis, are handled by the DCF model builder.